Two retail chains have merged, and the controller of the combined business suspects that it now pays twice for software that does the same work. She wants to look through the agreements and find the overlap, and she asks whether anything that connects to Claude addresses this.

Tropic, a plugin in the Claude marketplace with the tagline "Save money on Software + AI contracts", lists four tools named for contracts and redundant spending. For the agreements themselves there are `list_contracts` and `query_contract_documents`. For redundant spend, a second pair appears: `list_redundant_spend` and `get_redundant_spend`. These four belong to a set of 14 tools on the listing, whose other names include price benchmarks, suppliers and negotiation. To use them, the controller would connect Tropic to Claude with the listing's "Add to Claude" option.